A freelance developer is embedding video meetings into a tutoring website, and her browser console keeps showing four- and five-digit numbers when a session fails. Before reading each one, she wants to know roughly what kind of problem she has.

The Zoom plugin answers this. It is a Claude plugin for planning, building and debugging Zoom integrations, kept at `partner-built/zoom-plugin` in Anthropic's knowledge-work-plugins GitHub repository. Its meeting-sdk skill includes an error-code reference for the Zoom Meeting SDK for Web, and the reference sorts codes by range:

| Code range | Category |
|---|---|
| 0-2 | General/Success |
| 3000-3999 | Meeting Validation |
| 4000-4999 | Connection Status |
| 6000+ | System/Service |
| 10000+ | SDK Version |
| 13000+ | Simulive |

If she sees `3705`, she knows it belongs to meeting validation, while `4001` falls under connection status. She can then look up the exact row for its name and solution.